A backend engineer named Tomás has two bad options in front of him. His production agent calls tools dozens of times per job, and the results pile up. He can chop the transcript, or he can leave it whole and watch the quality of the work slide.

That dilemma is the reason Anthropic gave for introducing context management on the Claude Developer Platform on September 29, 2025. According to Anthropic, as production agents take on more complex tasks and generate more tool results, they often exhaust their effective context windows. Developers are then stuck choosing between cutting agent transcripts and degrading performance.

Context management addresses this in two ways. Context editing automatically removes stale tool calls and results so that only relevant data stays in context, and the memory tool saves valuable insights to files so they are preserved across sessions.